**Do I need the beta client for code execution, and how do I read stdout?**

*I was under the impression that code execution on the Claude API meant `client.Beta` in Go. Is that so for `CodeExecutionTool20260521Param`?*

No. In the Anthropic Go SDK, `CodeExecutionTool20260521Param` is non-beta and works on `client.Messages.New`. It returns a `BashCodeExecutionToolResultBlock`, whose `Content` field is a union, so check `b.Content.Type` before reading anything else. The type `"bash_code_execution_result"` carries `Stdout` and `ReturnCode`; otherwise read `ErrorCode`.

```go
switch b := block.AsAny().(type) {
case anthropic.BashCodeExecutionToolResultBlock:
    if b.Content.Type == "bash_code_execution_result" {
        fmt.Println("stdout:", b.Content.Stdout, "exit:", b.Content.ReturnCode)
    } else {
        fmt.Println("error:", b.Content.ErrorCode)
    }
}
```

Output can arrive as `CodeExecutionToolResultBlock` instead when another tool in the request lists code execution in its `AllowedCallers`.